Reviews account for eight of the 20 tools in one Claude marketplace plugin. Three names mention drafts: `get-draft-reviews`, `save-draft-review` and `validate-draft-review`. Two mention a reviewee: `get-review-context-for-reviewee` and `get-review-packet-for-reviewee`. The remaining three are `submit-review`, `find-reviews` and `get-review-cycles`. This set belongs to the Lattice plugin for Claude, which brings Lattice performance-management data into Claude.